**Middleware appends a reminder to each user message. Usually fine, but some tool turns fail. Pattern?**

*Claude API error: `was found without a corresponding ... block`. Previous `stop_reason` was `tool_use`.*

The failing turns are the ones where a server tool is still waiting to run, meaning its `server_tool_use` or `mcp_tool_use` block has no result block yet. In that state, any content after your `tool_result` blocks keeps the waiting tool from running, and your reminder is such content. Skip it on those turns and send only `tool_result` blocks, one for each client `tool_use` block.

Rule out a missing tool definition first. If the error ends with ``but no `<name>` tool was provided`` or `is not available after the last message`, that case takes priority: resend the same `tools` array, and the same `mcp_servers` for an MCP tool.